A logistics startup runs an agent that reroutes delayed freight. The developer notices that Claude reads a carrier's status, then fires off the next lookup straight away, even when the status deserved a second look.

What she wants more of is interleaved thinking: reasoning that Claude does between tool calls, after a result comes back. It is part of adaptive thinking, where Claude determines whether a result needs more thought. When the next call looks obvious, Claude often makes it without thinking first.

Claude Platform gives her two ways to push back when Claude moves on too fast. She can raise effort, or she can add a line to the system prompt that asks Claude to reflect on each tool result before acting. Both aim at the same thing, which is more reasoning partway through the loop.